An account manager at a three-person marketing agency has two clients with different needs. One runs its campaigns through Poptin. The other just wants a draft layout and wording to review, with no particular tool in mind. She wonders whether she needs a separate tool for each.

One pack handles both: the Email Design & Copy - Automations.app plugin from the Claude marketplace. It can prepare custom HTML for Poptin, which suits the first client. It can also be used for standalone design and copy drafts, which suits the second, so Poptin is an option and not a requirement. For the Poptin route, the plugin's `prepare-poptin-campaign` skill turns approved HTML and copy into a Poptin Campaign import package after the user opts in.